**Okta issuer URL format for Claude API Workload Identity Federation?**

The issuer URL of an Okta authorization server is your Okta domain, then `/oauth2/`, then the ID of the authorization server:

```
https://<your-domain>.okta.com/oauth2/<auth-server-id>
```

A filled-in example is `https://acme.okta.com/oauth2/aus1a2b3c4d5e6f7g8h9`. If you use Okta's built-in default server, the path is `/oauth2/default`, so the same domain gives `https://acme.okta.com/oauth2/default`.

This URL appears in two places. Okta writes it into the `iss` claim of the access tokens that it issues to a service app through `client_credentials`, and you supply it as `issuer_url` when you register the federation issuer with Anthropic.